Automatic pagination is a behavior of the `ant` CLI, the terminal tool for the Claude API. When a command calls a list endpoint, `ant` takes care of the paging on its own. This counts among the CLI's advantages over `curl`, next to building request bodies from typed flags or YAML, inlining files with `@path`, and extracting response fields with `--transform`.